**One of my fast lookup tools threw an exception and took down the whole TypeScript program from the "Build an async tool loop" tutorial. Did I copy something wrong?**

Probably not. The tutorial's programs leave error handling for your own tools to you, in every language. In an async tool loop on the Claude Messages API, catch the error and answer that tool call with a `failed` result, so that the loop continues. Do the same when a slow tool can't start at all. Anthropic's sample Python async tool loop, which is based on the tutorial's program, handles both cases this way. An error that ends the loop is costly here, because other slow calls may still be running in the background.